`.claude/agents/` definitions in a folder can claim agent names in Claude Code, including those of the Claude for Healthcare plugin, and can carry hooks that execute commands, the contracts skill's README warns. It calls this a Claude Code-level issue, reported and being addressed there, that no plugin-side setting fully closes. Until it is closed, the README says never to run Claude Code inside, or `--add-dir`, a folder received from outside. Users should copy the files rather than the folder, since a recursive copy would carry a hidden `.claude/` along:

```
cp received/*.pdf corpora/deal/
```